Three jobs are divided among three components in one read-only Claude plugin for InHeat customers in the European Union. Reaching ai.inheat.hu is the job of the Inheat Control connector. Guidance on answering InHeat questions and on connecting the connector comes from the "control" skill. Weekly health reporting on a single InHeat project belongs to the /project-health command. Together, the connector, the skill and the command are what the InHeat Control plugin includes.